Claude Code, Claude Tag in Slack, Claude for Microsoft 365, and Claude in Chrome are four ways to work with Claude beyond claude.ai. Three of them are tied to a particular environment: Slack, Microsoft 365, and Chrome. For Claude Code, the free course "Claude Code in Action" covers using Claude for development workflows.